A `tool_addition` block offers a tool to Claude, and a `tool_removal` block withdraws one. Both belong to mid-conversation tool changes, a Messages API beta enabled by a header such as `inline-tools-2026-09-15` on models that support mid-conversation system messages. The working pattern is to declare the full tool set in `tools` at the start and never edit that array afterward, steering availability with these blocks alone. A withdrawal is reversible, since `tool_addition` also re-offers a tool that an earlier `tool_removal` took away.